Keeping finance credentials away from most Slack channels depends on where an admin applies them, not on how they are packaged. If they apply to a single private channel, Claude's sessions elsewhere behave as though the credentials were never added. Moving the identical set up to a workspace or to all of Slack opens it to each channel underneath. In Claude Tag the package is called a bundle, and grouping credentials in one confines nothing until its placement is narrow.